**No quotes or spaces in vendor keys**

Because each vendor key gets interpolated into a YAML body during provisioning, a key with quotes or spaces in it is refused. The rule covers the two values you enter in `.env`, the National Park Service key and the Windy key. It is enforced by the setup script, `./agents/setup.sh`, of the road trip planner, a Claude Managed Agents quickstart in the `anthropics/claude-quickstarts` repository.